A newly hired product lead at a small software company finds her week split into many kinds of work. She drafts requirements on Monday, reshuffles priorities on Tuesday, reads customer interviews on Wednesday, and owes leadership a summary by Friday. She wonders whether one add-on for Claude handles all of these jobs.

The Product Management plugin, listed in the Claude marketplace on claude.com, is described as covering the full product management workflow. Its listing names six areas: writing feature specs, managing roadmaps, communicating with stakeholders, synthesizing user research, analyzing competitors, and tracking product metrics. Each area has a matching command: `/write-spec`, `/roadmap-update`, `/stakeholder-update`, `/synthesize-research`, `/competitive-brief`, and `/metrics-review`. She can get the plugin through the "Add to Claude" link on its marketplace page.